An engineering manager wants a list of allowed-but-flagged plugins sorted worst first. Her script ranked "unknown" as milder than "warn", and she isn't sure which of two verdict fields to sort on.

The `claude_plugin_security_scan_override_updated` activity in the Claude Compliance API feed (`GET /v1/compliance/activities`) includes an optional `scan` snapshot with two verdicts. `assessment` is the Anthropic security scan's own verdict. `combined_assessment` is the scan's overall verdict, and it is never less strict than `assessment`. Both take `fail`, `pass`, `unknown`, `unspecified` or `warn`. From least to most strict, the order is pass, warn, unknown, fail, so `unknown` ranks above `warn`, the opposite of her script. `unspecified` is not part of that order and needs its own handling. For a worst-first list she sorts on `combined_assessment`, and she sets aside records where `scan` is null because there was no scan or its result could not be read.